A graduate student building a spoken study partner keeps hearing that sending data in pieces makes voice apps feel faster. He wants to see numbers showing which change helps and by how much.

The Low Latency Voice Assistant Notebook, part of the ElevenLabs <> Claude cookbook in Anthropic's claude-cookbooks repository, is an interactive guide suited to that question. It teaches how to use ElevenLabs for speech-to-text transcription, how to generate Claude responses and measure latency, how streaming reduces time-to-first-token (the wait before the first piece of a response arrives), and how to stream text-to-speech for faster audio playback. Performance metrics and comparisons appear at each step, which lets him see the impact of every optimization. The cookbook places the notebook as Step 2, after environment setup and before the production script.